# The Layout of a Growth Pulse Report

The growth-pulse skill belongs to Anthropic's Small Business plugin, published in the GitHub repository anthropics/knowledge-work-plugins. Its output template, the file that fixes how the report is laid out, holds the report to one page and orders it in three layers: the story first, the numbers underneath, and three actions at the end.

A report begins with the heading "Growth pulse — <period>" and a single sentence on what that period says about the growth engine. Four headed parts follow, and an appendix of sources unavailable that run closes the page when there are any.

```
## Growth pulse — <period>

<One sentence: what this period actually says about the growth engine.>

### The numbers
### What's working
### What isn't
### Do these three things

<Appendix: sources unavailable this run, if any.>
```

"The numbers" carries five lines. Most pair a figure with a delta, meaning its change from an earlier period:

```
**Revenue** — <value>, <delta> · <channel breakdown in one line>
**Leads** — <count>, <delta> · <top source>
**Win rate** — <percent>, <delta>
**Ad return** — <multiple> on <spend> · <cost per lead, with trend>
**Sentiment** — <score>, <delta> · <dispute or churn signal>
```

Revenue adds a one-line breakdown by channel, Leads names the top source, and Sentiment adds a dispute or churn signal. Ad return has a different shape from the rest: it gives a multiple on spend, followed by cost per lead and its trend.

The headings are not all printed on every run. The template instructs Claude: "Omit any section with no data. Never print an empty header."